**Q: I'm adapting the S&P Global tear-sheet skill and need to know where the Sales/BD version saves its research. Which files, and at what point?**

Each result is saved right after its query. The Sales / Business Development reference in the S&P Global plugin instructs Claude to "Immediately write" the output of all three research queries to four files:

```
Query 1, company profile:        /tmp/tear-sheet/company-profile.txt
Query 1, raw financials:         /tmp/tear-sheet/financials.csv
Query 2, strategy + earnings:    /tmp/tear-sheet/earnings.txt
Query 3, relationships + news:   /tmp/tear-sheet/relationships.txt
```

Query 1 is the only one with two destinations, since its raw financials go to a CSV file separate from the profile text.